**New admin here. What is an "access bundle" in Claude Tag, and what do I attach it to?**

An access bundle is how Claude Tag, Claude working in Slack, packages access: a named set of connections (Claude Tag's own sign-ins to tools), repository grants, domains, plugins, and instructions. You attach a bundle to a scope, and three scopes exist. The Slack page is the organization-wide root that every channel gets. A workspace covers everything Claude Tag does in that paired Slack workspace. A single channel covers just that one room. Managing bundles is Owner-only, except on Enterprise, where a Claude Tag admin can manage them and a channel manager can create one for their assigned channel.